**Questions and answers about using Lightbringer in Claude**

Lightbringer is a Claude marketplace plugin for patent and invention management. The answers below apply once a user's Lightbringer organisation is connected.

**Which records can be looked up from the chat?**
Users can both search and read their portfolio of intellectual property. It covers inventions and patent applications, and also strategies and reports.

**Can a disclosure be evaluated?**
Yes. An invention disclosure is the written description of an invention, and the plugin can run Lightbringer's patent-analysis suite on one. The result is structured feedback that addresses the disclosure's clarity, its problem framing, and its completeness.

**Whose analysis is it?**
The patent-analysis suite is Lightbringer's own. The plugin lets a user run it from within a Claude conversation.

**What can someone do in a patent review?**
The plugin supports collaboration on reviews in several ways. A user can list the reviews, read the document under review together with its comment threads, and respond.

**How do review comments work?**
A user can add a new comment or reply to an existing one. Comments are anchored to specific passages, so each is tied to a particular part of the text.